**Six topics after the core eight**

Once eight core questions have established the basics of a demand letter, six more topics deal with strategy and risk. Question 9 covers leverage and BATNA, meaning each side's best alternative. Question 10 is downside tolerance, 11 is tone posture, and 12 is settlement-communication posture. Privilege filters come at 13, and 14 addresses admission and accord-and-satisfaction risk. Together these make up the strategic block, asked for material demands or under `--full`, in the `/demand-intake` skill of Anthropic's claude-for-legal repository.